A company with customers around the world receives support tickets in various languages. Under a traditional ML (machine learning) approach, covering each of those languages typically means maintaining a separate model or running an extensive translation process. Both burdens can be avoided with a classifier that is itself multilingual, and needing multilingual support of this kind is an indicator for routing tickets with Claude.